**Does the Claude API have any source-address restriction?**

Every call we make to Claude Managed Agents leaves through two static addresses at our office gateway. Can Anthropic refuse calls from anywhere else?

**Answer:** Yes, through IP allowlisting, a beta feature. It suits organizations whose requests come from fixed public IP addresses they control, which describes your setup. After you turn it on, the covered endpoints reject any request from an unlisted address. Those endpoints include the ones for agents, sessions, and vaults in Managed Agents, which is also in beta.

Check your platform first. For Managed Agents, IP allowlisting works only on the first-party Claude API, so it is unavailable if you reach Managed Agents another way. The list also applies to your entire organization, including Claude Console access.